**Our config file has a separate Claude Opus 4.6 model name for each cloud we deploy to. Can I collapse these into one constant?**

Almost. One string covers five of the six platforms that offer Claude Opus 4.6:

```
claude-opus-4-6
```

That model ID is the same on the Claude API, Microsoft Foundry, Claude Platform on AWS, Claude Models on Google Cloud (Google managed), and Claude Models on Google Cloud (Anthropic managed).

Keep one override for Amazon Bedrock (bedrock-runtime), which uses its own Bedrock-style ID, `global.anthropic.claude-opus-4-6-v1`. Be careful with the two AWS entries, because they are separate platforms: Claude Platform on AWS takes the plain `claude-opus-4-6`, while Amazon Bedrock (bedrock-runtime) takes the longer form. A shared default plus a single Bedrock exception is all your config needs.